A maintainer of an open-source library, Ravi, asks Claude Code in VS Code to find every file that uses an old function and then update one. He wants to jump straight to the files that turned up, and afterward to see the completed change with all the surrounding code rather than a fragment.

Claude Code 2.1.336 improved both steps in the VS Code extension's new look. For Grep and Glob rows, the lines in the chat that report Claude's searches, found files open as links under the row, and counts say what they count. Ravi clicks a link to open the file.

For the edit, Open diff now shows a finished edit in the diff editor with the whole file. Ravi uses it once the change is done and reads the modified lines alongside the rest of the file. Both improvements are stated for the new look.